On her Windows laptop, a developer at a landscaping-quote app needs to create a Claude storage bucket, but the command she was handed is written for a Unix shell. The Terraform setup for an Enterprise Frontier Safeguards (EFS) S3 bucket runs like this in bash or zsh:

```bash
terraform init
AWS_REGION=us-east-1 terraform apply -var "bucket_name=<bucket name>" \
  -var "organization_id=<organization id>" -var "region=us-east-1"
```

In PowerShell she sets the region first, leaves `AWS_REGION=...` off each terraform command and turns each backslash into a backtick:

```powershell
$env:AWS_REGION = "us-east-1"
terraform init
terraform apply -var "bucket_name=<bucket name>" `
  -var "organization_id=<organization id>" -var "region=us-east-1"
```

If the Claude Console's command names another region, that region replaces us-east-1 throughout. `organization_id` takes the Anthropic organization ID, copied exactly, and not the AWS Organizations ID; with a different value Anthropic cannot use the roles.